**Turning CI vulnerability findings into code scanning alerts**

To see scan results as code scanning alerts on GitHub, a workflow has to upload a SARIF report. One step reads the report directory from `$RUNNER_TEMP/claude-security-report-dir` and outputs the path of `CLAUDE-SECURITY-RESULTS.sarif` inside it. A second step passes that path to `github/codeql-action/upload-sarif@v4`. A job that failed on findings still runs them, thanks to `!cancelled()`. The permissions needed are `security-events: write` and, for the scheduled workflow, `actions: read`. These steps follow the Claude Security action; the upload, where `claude-security-report` is the first step's ID, is:

```yaml
      - uses: github/codeql-action/upload-sarif@v4
        if: ${{ !cancelled() && steps.claude-security-report.outputs.sarif != '' }}
        with:
          sarif_file: ${{ steps.claude-security-report.outputs.sarif }}
```